Five people at a consulting firm each want to know what connecting Claude to freee would do for their own desk. The finance lead prepares reports, the payroll clerk works out allowances, an account manager keeps estimates in spreadsheets, the sales director tracks profitability by client, and a consultant records her time.

The freee plugin's listing in the Claude marketplace gives one example use that matches each of them. The finance lead could generate financial reports in freee Accounting. The payroll clerk could calculate complex payroll allowances in freee HR. The account manager could import spreadsheet-based estimates into freee Invoicing. The sales director could compute client margins in freee Sales, and the consultant could log work hours in freee Project Management.

According to the listing, each of these is done the same way: the person describes what they need in conversation with Claude.